An event-planning assistant stores a simple true-or-false "connected" flag per venue, and it can't tell a venue that dropped its link from one that never set it up. The team wants to send those two groups different emails.

In Claude Platform OAuth linked billing (beta), calling `GET /v1/user_profiles/{id}` with the app's client ID in `oauth_app_id` (and the `user-profiles-search-2026-08-30` beta header) returns `connection_status.type`, which has three values:

| Value | Console label | Meaning |
| --- | --- | --- |
| `connected` | **Linked** | A connection to the app is active |
| `disconnected` | **Unlinked** | The profile was linked, and its connections have ended |
| `not_connected` | **Not linked** | The profile has never been linked to the app |

Venues marked `disconnected` get the "come back" email, and `not_connected` venues get the setup guide.